**Showing a launcher's resume command on exit**

When another program launches Claude Code, that program may have its own command for resuming a session. Version 2.1.323, released November 12, 2026, gave the launching program a way to have Claude Code's exit hint name that command. The launcher does this by setting `CLAUDE_CODE_RESUME_HINT_COMMAND`.